# Decision guide: what to show in a Claude model picker

**How should models be grouped?** Use the `line` field that the Models API returns for each model. It names the model line, so Claude Opus 4.5 and Claude Opus 4.6 both land under `opus`. Parsing `id` is the wrong approach. Reserve a place for models whose `line` is `null`, which belong to no line, and build the groups from the response, since Anthropic might add more lines.

**Should Mythos models be offered?** Only if your organization is verified through an Anthropic verification program, for example the Cyber Verification Program. Applying to the program that covers your use case is how access is requested. These limited-availability models have 1M-token context windows and 128K max output. Per MTok (million tokens), Claude Mythos 5.2 is $8 input and $40 output, while Claude Mythos 5.1 and Claude Mythos 5 are $10 and $50.

**How do older Sonnet and Haiku entries differ?** Claude Sonnet 5.5 and Claude Sonnet 5 ($2 input, $10 output) and Claude Sonnet 4.6 ($3, $15) handle 1M tokens of context and 128K of output. Claude Haiku 4.5 ($1, $5) handles 200K and 64K, which rules it out for a 400K-token prompt.

**What about Claude Sonnet 4.5 and Claude Sonnet 4?** Both are retired with one exception each. Claude Sonnet 4.5 belongs in the picker only on Amazon Bedrock (bedrock-runtime), and Claude Sonnet 4 only on Claude Models on Google Cloud (Google managed). Each costs $3 input and $15 output, with 200K context and 64K output.